**Q: I'm browsing the anthropics/claude-for-financial-advisors repo and found `providers/schwab/read-accounts.md`. What is that file for?**

It holds the rules Claude follows when it reads data from Schwab, a custodian, in Anthropic's Claude for Financial Advisors plugin. A read of this kind pulls a household's accounts, balances, positions, tax lots, gains, transactions, money movement or alerts.

The file has a narrow scope. It covers only what is particular to the answers Schwab gives, such as which tool returns an owner's role or how a loss is written. Everything else about a read follows that read's own instructions, including which fields it fills and what status it returns.